`fn (array $input): string` is the signature of the `run` closure in a PHP `BetaRunnableTool`, used by the beta tool runner of the Claude API's PHP SDK. The parameter is an array keyed by the tool's input names, so an argument `a` is read as `$input['a']`. The return value is a string, which means an array result goes through `json_encode` and a numeric result is cast with `(string)`.

```php
// Number, cast to a string
run: fn (array $input): string => (string) ($input['a'] + $input['b']),

// Structured data, encoded as JSON
run: fn (array $input): string => json_encode([
    'temperature' => '20°C',
    'condition' => 'Sunny',
]),
```